**Agent loop exit test for `computer_toolset_20260801`**

In Claude Platform's computer use tool, the agent loop is application code that repeats one cycle: read Claude's response, run the desktop actions it requests, and send the results back. Those actions are member tool calls, meaning `tool_use` blocks such as `zoom` or `key` that carry `"toolset_name": "computer"`. The loop has one exit test. A response with at least one member call means another cycle, and a response with none means the loop is finished. You write this loop when you handle `computer_toolset_20260801` calls yourself.